**Q: I'm pretty new to Claude and I keep hearing about skills, connectors and plugins. Do I have to hunt through a different menu for each one?**

No. Claude has a unified directory that puts skills, connectors and plugins in one place. You can find and install everything that customizes Claude there, without switching between separate menus for each type. The directory has a tab for each of the three, so you pick Skills, Connectors or Plugins depending on what you're after.

If you're on a Team or Enterprise plan, the directory has a second job: it's where the skills and plugins published to your organization appear.